An integration that predates Claude's computer toolset has to send a beta header on each call, not just the first one in a session. That requirement applies to the two older, still-beta versions of the computer use tool, the feature that lets Claude operate a desktop. Each version has a header of its own, and the beta Messages API reference documents their parameters. The two versions are `computer_20251124`, paired with `computer-use-2025-11-24`, and `computer_20250124`, paired with `computer-use-2025-01-24`.